**Q: My expense API returns hundreds of bulky records per employee. I assumed that every tool result lands in Claude's context no matter what. Does Programmatic Tool Calling change that?**

It does. With Programmatic Tool Calling (PTC) on the Claude API, Claude writes code that calls tools in the code execution environment and can filter the results there. In the Claude Cookbook's expense example (November 24, 2025, claude-sonnet-4-6), the code fetched Q3 expenses for 8 engineering team members and printed a short summary of the 3 whose travel totals exceeded the $5,000 standard budget:

```
ENG001: Alice Chen - $9177.88
ENG003: Carol White - $6483.49
ENG007: Grace Taylor - $5289.35
```

The raw expense records were processed in code and never reached the model's context.